**We want a "show reasoning" panel in our app. Does the Claude API send the thinking text automatically?**

Not on Fable 5/5.1/5.2, Mythos 5/5.1/5.2, Opus 4.7+ or Sonnet 5+. On those models the thinking display defaults to omitted, which means thinking blocks arrive with empty text and your panel would be blank. Seeing the text is opt-in: add `"display": "summarized"` to the `thinking` parameter. With the Python SDK:

```python
response = client.messages.create(
    model="claude-opus-5-6",
    max_tokens=16000,
    thinking={"type": "adaptive", "display": "summarized"},
    messages=[{"role": "user", "content": "Which is larger, 27 * 453 or 12000?"}]
)
```

Fill the panel from `block.thinking` on each block in `response.content` whose `type` is `"thinking"`.